`ListAccountTelemetryDestinationWorkspaces` is the action that Terraform needs on Claude Platform on AWS to read the workspace list of an `anthropic_telemetry_destination`, the Anthropic Terraform provider's resource for an OpenTelemetry destination. That list records which workspaces the destination includes or excludes. If the action is missing, Terraform issues a warning and does not see changes to the list.